A nonprofit director has agreed to debate a funding policy on community radio. She has heard that Claude can build her something to rehearse with, but she wants a picture of the finished tool before she spends an evening on it.

The Claude Academy debate practice example gives her one. There, Claude creates a Debate Practice Simulator as a React artifact, an interactive tool that Claude builds for the user. It has three phases. The Research Phase produces a brief on the strongest opposing arguments and an opponent persona. The Practice Interface is where she answers challenges and gets real-time evaluation from Claude. The Analysis Phase reviews her performance across the rounds. To get a tool of this kind, she tells Claude her topic and asks for an interactive simulator with performance feedback after each round.